During a company hackathon, an organizer runs an export of everything the teams have built with Claude. He follows every page to the end, yet a dashboard that went live halfway through the run is not in the file.

His export used `GET /v1/compliance/apps/code/artifacts`, the List Code Artifacts endpoint of the Claude Compliance API. It sorts Artifacts by identifier and not by creation time, so a new Artifact does not necessarily join the end of the list. One that is published while an export is running may land before the cursor, the position that pagination has already reached, and be omitted from that run.

For an export that is complete for a point in time, he should re-enumerate after publishing quiesces. In practice he waits until the teams have stopped publishing and then pages through the listing again from the beginning.